On a freight broker's load-matching agent, Claude Haiku 4.5 looks up trucks and starts assigning loads without ever checking its plan with the stronger model it was given. The setup is the advisor tool, in beta on the Messages API with the `advisor-tool-2026-03-01` header. A faster executor model does the work and can consult a higher-intelligence advisor model mid-generation.

The remedy for an executor that calls too rarely is a mid-conversation nudge. When a Haiku executor finishes its first assistant turn with no advisor call, the application sends a short reminder as another user message, ahead of the second assistant turn. In Python:

```python
NUDGE_TEXT = (
    "You have not consulted the advisor yet. If the task has a non-obvious "
    "design decision or a failure mode you haven't ruled out, call advisor "
    "now before committing to an approach."
)
messages.append({"role": "user", "content": NUDGE_TEXT})
```

Anthropic's testing measured pass rates roughly 7 percentage points higher on Claude Haiku 4.5 with this reminder.